**Q: When the video status callback fires in a Zoom Video SDK Windows app, how do I walk the list of users, and what should happen with my own user?**

In the Windows Canvas API example from the Zoom plugin for Claude (Anthropic's knowledge-work-plugins repository), `onUserVideoStatusChanged` receives an `IVideoSDKVector<IZoomVideoSDKUser*>` list and loops over it with `GetCount()` and `GetItem(i)`. Before the loop it gets the local user from `g_sdk->getSessionInfo()->getMyself()`, and inside the loop it skips that user:

```cpp
IZoomVideoSDKUser* myself = g_sdk->getSessionInfo()->getMyself();

for (int i = 0; i < userList->GetCount(); i++) {
    IZoomVideoSDKUser* user = userList->GetItem(i);

    // Skip self (handled separately)
    if (user == myself) continue;
}
```

The local user is skipped because self video is handled separately. In the example's flow, the app subscribes to self video in `onSessionJoin`.